**Q: Our team showed the invention publicly about five months ago. I assume the invention-intake skill treats that as urgent even though the US year isn't up. Am I right?**

You are. The `/ip-legal:invention-intake` skill, in the ip-legal plugin of Anthropic's claude-for-legal repository, gives an invention publicly disclosed within the last 12 months a 🟡 verdict labeled "clock is running." Its reasoning is that the US one-year clock is already running and foreign rights may already be lost. The skill calls the situation urgent and directs Claude to confirm the disclosure date and route to filing immediately. It also has a within-one-year US disclosure flagged as time-sensitive at the top of the output.